An educator who builds course materials with AI still has to confirm that the content is accurate, look for bias, keep sensitive data protected, and be open about what the AI did. Checking that every quiz answer is correct is one instance, and recording the AI's contribution to lecture slides is another. The AI Fluency for Educators course on Claude Academy groups these duties under Diligence, a part of its 4D framework.